**What does the delete call for a telemetry destination look like when Claude is on Google Cloud, the Anthropic managed setup? I'm already logged in with gcloud.**

On Google Cloud (Anthropic managed), the request goes to `claude.googleapis.com` under your project, and it authenticates with a gcloud access token sent as a Bearer token:

```bash
curl https://claude.googleapis.com/v1/projects/$ANTHROPIC_GOOGLE_CLOUD_PROJECT/locations/global/claudeOrganization/invoke/v1/organizations/telemetry_destinations/$DESTINATION_ID \
    -X DELETE \
    -H 'anthropic-version: 2026-10-21' \
    -H "Authorization: Bearer $(gcloud auth application-default print-access-token)"
```

Set `ANTHROPIC_GOOGLE_CLOUD_PROJECT` to your project and `DESTINATION_ID` to the destination's `tdst_...` ID. The shell runs `gcloud auth application-default print-access-token` inline to supply the token. This is the Delete a Telemetry Destination endpoint, so it removes the destination and its workspace list, stops spans from being sent there, and can't be reversed.